# Lab exercise: a long tool session on Claude Sonnet 5.6

**Goal:** observe how a Messages API agent on Claude Sonnet 5.6 behaves when its context and tools change during a conversation.

**Setup:** build an inventory agent with two tools of your own, one that looks up stock counts and one that places orders. Turn on context editing, the feature that clears old content, using the `clear_tool_uses_20250919` strategy for tool results.

## Part 1: let results get cleared

Run lookups until the early results are cleared, then ask about an item from the first lookup. Record which of these happens:

- **The agent repeats the lookup.** Claude Sonnet 5.6 receives no warning ahead of the clearing, unlike Claude 5.5 and earlier models, and it might retrieve the same results again.
- **The agent states a count with no lookup.** Compare it with the real value. Claude Sonnet 5.6 can invent cleared values, as can Claude Sonnet 5.5.

Either outcome is a reason to check that the agent retains the results it will need later.

## Part 2: withdraw the ordering tool

First, simply omit the ordering tool from the next request's `tools`. The API treats this as an edit to earlier turns. If the request goes through without an error, watch the following turns, because Claude Sonnet 5.6 might still try to place orders.

Restart the session and withdraw the tool with a `tool_removal` block instead. This is the recommended method, and it is in beta.

## Part 3: add an instruction late

Insert a system message partway through the session, for example one announcing a stock freeze. If your previous model was Claude Sonnet 5, Sonnet 4.6, Sonnet 4.5, Sonnet 4 or Claude Haiku 4.5, mid-conversation system messages are a capability you gain with Claude Sonnet 5.6. So is changing tools mid-conversation, which is in beta.